An ambiguous method call results from passing a bare `null` to `previousMessageId` in the Claude API Java SDK. Casting the null to `String` resolves it, and this is the form for the opening turn of a conversation:

```java
.diagnostics(DiagnosticsParam.builder().previousMessageId((String) null).build())
```

From the second turn on, the builder receives `.previousMessageId(previous.id())`, the id of the prior message. These calls enable cache diagnostics, which is non-beta and is used with a cached block carrying `CacheControlEphemeral`.